**Q: I do equity research more than trading, so live pricing matters less to me. Does the LSEG Connector for Claude have anything for consensus, company financials, the economy or news?**

It lists tools whose names match each of those areas. In the Claude marketplace, the LSEG (London Stock Exchange Group) Connector shows three tools with the `qa_` prefix: `qa_ibes_consensus` for consensus, `qa_macroeconomic` for macroeconomic data and `qa_company_fundamentals` for company fundamentals. For headlines there is `insight_headlines`. A fifth tool, `tscc_historical_pricing_summaries`, is named for summaries of historical pricing. All five belong to the set of 20 tools on the listing, which also includes pricing, curve, volatility surface and fixed income tools.